Having browsed the library's code on GitHub, a developer adding Claude-written lot descriptions to an auction site copies the repository name into a Composer command. A teammate stops them and asks whether that is really the name the package is published under.

It is not. The Anthropic PHP SDK goes by two different names. On GitHub, the repository is `anthropics/anthropic-sdk-php`. On Packagist, the PHP package registry, it is listed as `anthropic-ai/sdk`, and that is the name to give Composer:

```bash
composer require "anthropic-ai/sdk" "guzzlehttp/guzzle:^7"
```

Both halves differ: `anthropics` versus `anthropic-ai`, and `anthropic-sdk-php` versus `sdk`. The command also adds Guzzle, the recommended HTTP client, which the SDK configures for streaming automatically. The auction site needs PHP 8.1.0 or higher.